**Our provisioning job has only created 60 credentials in a Claude Tag Bundle, but the next create fails with `credential_limit_exceeded`. What's going on?**

The Bundle holds 100 credentials already, once you count the ones that people added. The Claude Tag API (beta, Claude Enterprise organizations only) lets you add credentials until a Bundle contains 100 in total, whoever created them. Past that point, `POST /credentials` returns `400` with `credential_limit_exceeded`.

Page through `GET /credentials` for that Bundle to see the full set, not just what your job made. To free room, delete ones you no longer need: use `DELETE /credentials/{credential_id}` for ordinary credentials, and claude.ai for those whose `read_only` is `true`.